New to Claude Platform, a hobbyist making a model-railway layout helper finds that ordinary requests need no special flag, yet the progress lines they want during long reasoning seem to demand a dated string. They ask what the string is for.

It is a beta header. Beta headers give access to experimental features and new model capabilities before those become part of the standard API. Thinking titles, the short status lines that stream while Claude thinks, are one such feature, available on select models through the Messages API. Their header is `thinking-display-titles-2026-12-01`, and it goes with each request. The Python SDK takes it in `betas`:

```python
client = anthropic.Anthropic()

with client.beta.messages.stream(
    model="claude-opus-5-6",
    max_tokens=16000,
    betas=["thinking-display-titles-2026-12-01"],
    thinking={"type": "adaptive", "display": "titles"},
    messages=[{"role": "user", "content": "Design a loop with two sidings."}],
) as stream:
    for event in stream:
        if event.type == "thinking":
            print(event.thinking, end="", flush=True)
```

Leaving the header out while asking for `"titles"` produces a 400 error.